Pavel converts a large decision flowchart into JavaScript with a home-made generator, which wraps each step's code block inside the previous one. He wants to ship the output as part of a Claude Code add-on, and the flowchart has about 3,000 chained steps.

The add-on is a mod, a plugin whose entry point is a hooks module that exports `register(on, options)`. In one file of a hooks module, scopes such as functions, blocks, and loops can be nested inside one another at most 2,000 deep. His generated file would go past that.

The limit concerns how deep scopes sit inside each other, counted per file. Pavel should change the generator to emit the steps side by side, or as a data table read by one short loop, so that nesting stays within 2,000.